**Questions and answers on the Millentic connector for Claude**

*What is a Millentic Interface, and who can use one?*
It is an internal app that Claude builds through the Millentic connector, which is listed in the Claude marketplace. Interfaces work on live company data, carry the company's brand, may contain forms and are able to trigger automations. They can be shared with the team, and guests outside the company can be given access limited to what they should see.

*Do definitions carry over between conversations?*
Millentic's listing says that Claude remembers business rules it is taught, for instance what counts as revenue, and that answers therefore stay consistent from one conversation to another.

*Which tools mention Interfaces or forms?*
For Interfaces, the listed names include `create_interface`, `delete_interface`, `add_interface_asset` and `configure_interface_access`. For forms they include `create_form`, `delete_form`, `close_form` and `configure_form_access`.

*Which mention queries or models?*
The listing names `construct_query`, `analyze_query_performance`, `compare_model_to_query`, `create_model` and `delete_model`.

*What about dashboards, reports, automations and agents?*
Each has a creation tool and a deletion tool: `create_dashboard` and `delete_dashboard`, `create_report` and `delete_report`, `create_automation` and `delete_automation`, `create_agent` and `delete_agent`.

*Are there others?*
Two names refer to workspaces, `create_workspace` and `add_resources_to_workspace`. The listing also includes `apply_source_replacement`.